Hiro manages identity and team membership at his company. While mapping teams for the Claude launch, he wonders how to keep one team on narrower permissions than the engineers who sit beside them.

In Claude Enterprise, the answer lies in the Structure decision. When a regulated function's members sit in their own group, the union rule, which determines what members receive from their group memberships, gives them nothing broader than their own group's role.

Pluto, the example company in Claude Academy's Claude Enterprise course, works this way. It has a cross-unit Engineering group and also a dedicated payments-eng group for its regulated function, Payments & Trust, which isolates that function's settings without a second organization. Hiro takes the same approach and checks his group mapping before kickoff, since the mapping is a hard-to-undo setting.